**A failed restart with nothing to resume**

Ben, a technical writer trying Claude Code for the first time, opened a new session and asked for the fullscreen display before typing anything else. The program exited and left a short message:

```text
Claude Code couldn't restart. Start Claude Code again.
```

The `/tui` command switches renderers by restarting the Claude Code process, and this time the new process couldn't start, so Claude Code exited with status 1. The short wording appears when the restart had no conversation to reopen, for example because `/tui` was the first input in a new session.

Ben only needs to run `claude` again in his shell. The longer version of the message, which says `Your conversation is saved` and points to `/resume`, applies when a conversation is on disk to pick up.